`client.organization.workspaces.members` is the Python SDK namespace of the Claude Admin API for user access to specific workspaces. Its `add` method puts a user in a workspace with a `workspace_role`, and its `list` method returns members that each have `user_id` and `workspace_role`. Both take the workspace ID first. Adding a member in a Claude Console organization is run with an access token in `ANTHROPIC_AUTH_TOKEN` and `ANTHROPIC_API_KEY` unset.

```python
client = anthropic.Anthropic()

member = client.organization.workspaces.members.add(
    "wrkspc_01JwQvzr7rXLA5AGx3HKfFUJ",
    user_id="user_01WxYzAbCdEfGhJkMnPqRsTu",
    workspace_role="workspace_developer",
)

members = client.organization.workspaces.members.list(
    "wrkspc_01JwQvzr7rXLA5AGx3HKfFUJ", limit=10
)
```